**Total newcomer to SPIRE. If I follow the quickstart, will I end up with everything the Claude API's `discovery` federation needs?**

Not quite, because one component is missing. The SPIRE OIDC Discovery Provider is not part of a default SPIRE install. For a first-time setup aimed at Anthropic's Workload Identity Federation, work in this order:

1. Deploy SPIRE Server and SPIRE Agent using the SPIRE quickstart.
2. Add the OIDC Discovery Provider as its own service next to SPIRE Server.

The provider publishes the OIDC discovery document and signing keys for your trust domain. In `discovery` mode, Anthropic reads that document from a public HTTPS URL, so federation depends on the provider being both deployed and publicly reachable.